Claude's data export includes monthly recaps of earlier months. A monthly recap is the summary of your Claude usage shown on the Reflect page, offered on Free, Pro, Max and Ultra plans. The export holds saved recaps even when the Reflect page does not show them, but it leaves out recaps you deleted and recaps the app hides, for example because a newer recap for the same months replaced them or a chat, session or task they used was deleted. In some cases, a recap of deleted content can appear until it is removed. Exports are made on the web or Claude Desktop.